**`clangd-lsp`, `csharp-lsp` and `swift-lsp`**

Three Claude Code code intelligence plugins, each pairing Claude Code with a language server binary on your machine, cover these languages:

| Plugin | Language | Binary |
| :- | :- | :- |
| `clangd-lsp` | C/C++ | `clangd` |
| `csharp-lsp` | C# | `csharp-ls`, a .NET tool |
| `swift-lsp` | Swift | `sourcekit-lsp`, included with the Swift toolchain |

They give Claude diagnostics and code navigation in terminal sessions. Cloud sessions don't start plugin language servers.